The system prompt for a genealogy research tool contains the line "Always give the user a definite answer." Its developer added it to make the product feel confident. Now a tester reports birth years and village names that appear in none of the uploaded family records. These are hallucinations: statements in the output that are made up.

One technique for minimizing hallucinations in Claude's outputs is allowing Claude to express uncertainty. Her instruction forbids exactly that, so she can replace it in her Claude API prompt with wording such as:

```
If the records do not establish a fact, say that you are not sure.
```

The technique minimizes hallucinations and is one of several. Grounding responses in direct quotes and verifying claims with citations are two more. The guide to all three is at https://platform.claude.com/docs/en/test-and-evaluate/strengthen-guardrails/reduce-hallucinations.